**Should my gateway clean up odd Bedrock stream events after a guardrail block?**

While testing Claude Code through our LLM gateway, I saw Amazon Bedrock emit events for a content block that had already received its `content_block_stop`. It happened when a guardrail blocked the reply. That looks malformed, so I was going to drop those events.

Leave them in. When an Amazon Bedrock guardrail blocks a reply, the events that Bedrock sends can point at a content block whose `content_block_stop` came earlier. Claude Code depends on getting those events just as Bedrock sent them. If your gateway validates stream events, make sure the validation lets this sequence through without removing or rewriting anything.